**I've been running `helm upgrade` on our Claude Enterprise MCP tunnel with our own CA, and I need setup to run again. What am I missing, and what if the upgrade fails?**

With your own certificate authority (CA), add `--set setup.force=true` after `-f values.yaml` when you apply the change, and leave the release installed. If an upgrade failed, also leave the release in place and repeat the same `helm upgrade`.

Uninstalling is for a failed first install. Check the history:

```bash
helm history mcp-tunnel -n mcp-tunnel
```

When it shows only a failed revision 1, run `helm uninstall mcp-tunnel -n mcp-tunnel`, which keeps the `mcp-tunnel` Secret, and install the chart again. Substitute your install name if it differs. Research preview tunnels must be on release 3.0.0 or later.